Amara maintains a research lab's file server and runs a Python agent that reorganizes experiment folders. It needs the shell, but she wants `rm` commands refused, even during unattended runs. So far she has only put "never delete files" in the prompt.

The Python Agent SDK enforces this with `disallowed_tools` in `ClaudeAgentOptions`, a `list[str]` that defaults to `[]`. Entries come in two styles. A bare name such as `"Bash"` removes the tool from Claude's context entirely, which is too much for Amara. A scoped rule such as `"Bash(rm *)"` leaves the tool available and denies matching calls in every permission mode, including `bypassPermissions`.

```python
from claude_agent_sdk import ClaudeAgentOptions

options = ClaudeAgentOptions(
    disallowed_tools=["Bash(rm *)"],
)
```

The scoped rule matches the command as written, so Amara treats it as a check on the command's text rather than on its effect.